**Q: Our overnight job asks Claude to analyze hard proofs, maybe 50,000 tokens of reasoning each. Connections keep dropping. Should we just retry harder?**

Move those requests to batch processing. Responses take longer whenever Claude thinks, and a Claude API request with more than about 32,000 tokens of thinking can hit timeouts and connection limits. At roughly 50,000 tokens your proofs are well past that mark, so a retried request faces the same limits as the first attempt.

Treat 32,000 as an approximate line: requests that need more thinking than that belong in batches. Set `max_tokens` high enough for both the reasoning and the written result, because thinking and text count against it together. If a problem doesn't need that depth, lowering `output_config.effort` reduces latency.